Skipping both encoding and uploading is possible when the PDF to be cited already has a web address. The Claude API's Python SDK request names the address and enables citations on the block:

```python
client = anthropic.Anthropic()

response = client.messages.create(
    model="claude-opus-5-6",
    max_tokens=1024,
    messages=[
        {
            "role": "user",
            "content": [
                {
                    "type": "document",
                    "source": {
                        "type": "url",
                        "url": "https://assets.anthropic.com/m/1cd9d098ac3e6467/original/Claude-3-Model-Card-October-Addendum.pdf",
                    },
                    "citations": {"enabled": True},
                },
                {"type": "text", "text": "Summarize this document."},
            ],
        }
    ],
)
```

The PDF must contain extractable text to be citable. Of the three PDF options (base64, URL, `file_id`), this one is the `url` source.